Daniel, a freelance developer, has promised a marketing agency a Zoom Team Chat bot that passes staff questions to a language model and posts the answer back. He needs the shape of the code from incoming text to outgoing reply.

The partner-built Zoom plugin in Anthropic's knowledge-work-plugins repository shows it in its example handler for `bot_notification`, the event Zoom sends when a user messages the bot. The handler passes `cmd`, the user's input, to a processing function such as an LLM call. It then calls `sendChatbotMessage` with `toJid` (the channel or direct message to answer), `accountId` and a message body, and returns status 200.

```javascript
async function handleBotNotification(payload, res) {
  const { toJid, cmd, accountId, userName } = payload;
  
  console.log(`${userName} sent: ${cmd}`);
  
  // Process command (e.g., call LLM)
  const response = await processCommand(cmd);
  
  // Send response
  await sendChatbotMessage(toJid, accountId, {
    body: [{ type: 'message', text: response }]
  });
  
  return res.status(200).json({ success: true });
}
```

The same guide warns that Zoom expects its 200 within 3 seconds, so awaiting a slow LLM call first may time out.